**User preferences endpoint of the Compliance API**

The user preferences endpoint, added in beta on October 15, 2026 for Claude Enterprise organizations, returns two kinds of saved text for each organization member: **Instructions for Claude** from claude.ai and **Global instructions** from Cowork.

```
GET /v1/compliance/organizations/{org_uuid}/user_preferences
```

The call uses the organization's existing Compliance Access Key and needs the `read:compliance_user_data` scope. A later change, on January 5, 2027, made the endpoint withhold some members' saved instructions, so those members appear to have none.